A training coordinator walks new employees through Claude Desktop in a classroom session and wants everyone to land directly on the home screen, with no opening question about their job and no automatic tour.

The administrator can arrange this in Claude Desktop on third-party platforms (3P), version 20.10192.0 or later, by setting `disableFeatureDiscovery` to `true`:

```json
{
  "disableFeatureDiscovery": true
}
```

The key skips both the question that asks new users what kind of work they do and the guided setup, a first task in which Claude shows the organization's plugins and connectors. It has a side effect: the app's announcements of new features are hidden too.

The guided setup remains available on request. An employee who wants it later enters `/setup-claude` in the message box.